**How does a session with the Intuition Pumps skill begin, and why spend so long on choosing a problem instead of just starting experiments?**

Once the user is ready, the Intuition Pumps skill in Anthropic's bio-research plugin tells Claude to guide them through the Phase 1 questions. These are initial discovery questions on the user's field, interests, strengths, constraints and rating of their current idea.

As for the time spent, the skill's key message is that "spending extra time on problem choice is the highest-leverage activity in science." It also claims that a well-chosen problem executed reasonably well will have more impact than a mediocre problem executed brilliantly.